**`last_assistant_message` in Claude Code hook inputs**

`last_assistant_message` is a field that Claude Code 2.1.47, released on February 18, 2026, added to the input of two hook events, Stop and SubagentStop. The field holds the text of the final assistant response. With it, a hook attached to either event could read that closing text straight from its input, and parsing a transcript file was no longer necessary to get it.